**Did the new limit on unattended Claude Code engines take effect?**

An administrator who has capped how long Claude Code engines run on a Linux SSH host with no Claude Desktop connection can verify the cap per device. After one connection from Claude Desktop and a one-minute wait, the SSH user runs a loop that prints each remote server's latest logged line about `/etc/claude-desktop-ssh/settings.json`:

```bash
for log in ~/.claude/remote/run/*/remote-server.log; do echo "$log"; grep '\[Server\].*claude-desktop-ssh/settings.json' "$log" | tail -n 1; done
```

Lines written before the settings file was written don't count. Devices must run Claude Desktop 6.6395.0 or later, and the logs being searched are named `remote-server.log`.